**Agents and sessions that disappear after a restart**

If agents, sessions, and session history are gone after a self-hosted Claude Managed Agents server restarts, check where the server was holding them. Out of the box, with no storage set up, they live only in the server's memory, which a restart wipes. To keep them out of memory-only storage, set up a database for the server, which then becomes the place where it stores that data.